**Q: Any real-world numbers for Claude Managed Agents?**

One set appears on Anthropic's Claude enterprise solutions page, for a large North American software company that uses the product. Claude Managed Agents is part of Claude Platform's harnesses and infrastructure for shipping production-grade agents. The company said: "We saw 12 hours of prototyping work collapse into about 20 minutes. Then your whole team can jump in and refine it together." Anthropic's page reported a 97% reduction in prototyping time for this customer, and 30+ concurrent agent tasks from a single task board.